A screenwriter thinks best out loud, and typing slows him down enough that ideas slip away. He would rather say a plot problem to Claude than write it. Voice dictation in quick entry, the Claude Desktop feature that reaches Claude from any Mac app, does this on macOS 14 or later, once the voice shortcut has been enabled (it is off by default).

He presses Caps Lock to start and speaks, watching his words get transcribed in real time. A second press of Caps Lock stops the dictation. He reviews the transcript and clicks the arrow to send it to Claude, which receives it as text like any typed message.

Dictation needs the macOS Speech recognition permission, and Claude Desktop must be running, though its window doesn't have to be visible.